# Self-Test: When Pre-Warming the Claude Prompt Cache Pays Off

A pre-warm is a Claude API request with `max_tokens: 0` that writes a shared prompt prefix to the cache before real traffic arrives. The TTL is the lifetime of a cache entry, 5 minutes by default. Answer each item before reading the explanation.

**1. A nightly background job has a huge shared prefix and a known start time. Should it pre-warm?**
No. Three conditions must all hold: first-request latency is visible to users (chat, voice or interactive use), the shared prefix is large enough that a cold write is noticeably slow, and a moment exists before traffic, such as app startup, worker boot, post-deploy or the start of a scheduled window. A background job fails the first.

**2. True or false: a pre-warm is free because it generates nothing.**
False. No output tokens are billed, yet the normal cache-write charge applies on `cache_creation_input_tokens`. That charge buys lower time to first token on the next real request.

**3. Name the four cases in which to skip it.**
Continuous traffic with requests no more than the TTL apart, where the warm call is a pure extra write; a prefix that is small or below the cacheable minimum; a prefix that varies per request or user; and speculative warming of many distinct prefixes, where each ~1.25× write can cost more than the latency saved.

**4. A chat app receives a request about every minute. How often should it re-warm?**
It needs no interval re-warm. Requests arriving more often than every 5 minutes keep the entry warm themselves.

**5. The same app goes quiet for long stretches between bursts. What changes?**
Gaps longer than the TTL justify scheduled re-warms. Either re-warm just under the TTL, or switch to `ttl: "1h"` and re-warm less often.